A CI pipeline at a drone-photography booking site generates role names from the project title. The new project, a bucket for the Claude assistant's safety data, would therefore deploy under a role called `anthropic-efs-deploy`.

The engineer needs to override that name before the first run. In Enterprise Frontier Safeguards (EFS, in beta) customer-owned storage on Amazon S3, the bucket policy from the setup file refuses every IAM role whose name starts with `anthropic-efs-`, apart from the roles belonging to that setup. A role that her pipeline creates isn't one of them.

The rule for her own roles covers both names and paths: keep `anthropic-efs-` out of each. It applies to the role that deploys the CloudFormation or Terraform file too. A name such as `drone-storage-deploy`, on a path without that string, avoids the refusal.